A business development rep at a staffing agency writes first-contact emails in the morning, bids in the afternoon and short public posts in between. He wants to know whether the company's guidelines will tell him how to adjust for each.

The guideline template in Tribe AI's Brand Voice plugin for Claude Cowork covers this with a tone matrix, headed "Tone-by-Context Matrix". It holds that voice is constant while tone flexes by context along three dimensions: formality, energy and technical depth. The usage notes say the matrix should cover at minimum three contexts: cold outreach, proposals and social media. The template's rows for them read:

```markdown
| Cold outreach | Medium | High | Low | Hook fast, earn attention |
| Enterprise proposal | High | Medium | High | ROI and precision |
| Social media | Low-Medium | High | Low | Brevity and personality |
```